Samir wrote the JavaScript for his first Claude Code add-on and saved it next to a manifest. He has not yet told Claude Code which script to start from, and he is looking for the place to do it.

A Claude Code mod names its entry point, the module holding its code, in `hooks/hooks.json`. The file has a `modules` array. For a mod in a directory called `gallery`, Samir saves this as `gallery/hooks/hooks.json`:

```json
{
  "modules": ["./register.js"]
}
```

The code it names is saved as `gallery/hooks/register.js`, in the same `hooks` directory. That makes `hooks.json` one of three files in a minimal mod, together with `register.js` and the manifest at `gallery/.claude-plugin/plugin.json`. Once all three exist, `claude --plugin-dir ./gallery` starts Claude Code with the mod.